"System prompt" and "system card" sound alike, but for Claude Fable 5.1 they are separate documents with separate jobs. The system prompt page displays the prompt that the model uses on claude.ai and the Claude apps. The system card gives Anthropic's safety evaluations and deployment decisions, and it covers Claude Mythos 5.1 as well as Claude Fable 5.1.